**Q: DCF Skill in Claude for Financial Services: what comes out, and what data should go in?**

The Discounted Cash Flow (DCF) modeling Skill builds DCF valuation models with WACC calculations, scenario toggles, and sensitivity tables. It produces three outputs:

- An Excel DCF model with detailed cash flow projections and valuation
- A sensitivity analysis showing the impact of key assumptions
- An executive summary with the valuation range and key drivers

For inputs, the suggested sources are public company fundamentals from FactSet, CapIQ, or Daloopa, consensus estimates from FactSet, and broker research.

A request such as "Create a DCF model for Company XYZ" triggers the Skill automatically. It is in research preview and available exclusively to Claude for Financial Services users who sign up on the waitlist.